A login URL is not acceptable evidence of which product, version or hosting a plant system uses. When the system's name leaves those details unclear, the person to ask is its administrator. Even with the answers in hand, knowing version and hosting only narrows the search; whether a given connection route works remains unproven. Claude receives these instructions from Step 1 of `custom-connector`, a skill in the Claude for Manufacturing plugin.